Ordered results and simpler concurrency code were the reasons Claude gave for changing how an async Python API client waits on its requests. The client under review relied on `asyncio.as_completed()`. For the job of fetching a list of endpoints and returning everything, Claude judged a single awaited call to be cleaner, and that call is `asyncio.gather()`:

```python
results = await asyncio.gather(*tasks)
```

Here `tasks` holds one fetch coroutine per endpoint. The recommendation is specific to this use case and appears in the memory tool code review demo of the Claude Cookbook "Memory & context management with Claude Sonnet 4.6", dated May 22, 2025.